Your library is a row in the Claude sidebar that the Claude changelog announced as available on December 14, 2026. It took the place of the sidebar's Artifacts row on the Free, Pro, Max, and Ultra plans, on the web and in Claude Desktop. The changelog entry was titled "Your library is now available" and was filed under the Claude product, the Artifacts feature and the Individual account type.